**Question from a dashboard builder:** I want one row per thread plus a grand total for a Claude Managed Agents session. Which objects hold those numbers?

**Answer:** For the rows, read each thread's own `usage`, which has that thread's `list_cost` and `active_seconds`. For the grand total, read the `usage` field on the session object, or take it from a `session.usage` event, which reports the same session-wide totals. Fill the total row from the session figure directly and do not compute it from the rows above. Per-thread costs do not sum to the session total, and the session figure is the authoritative one. Use the thread rows for comparing threads with each other, and label them as a breakdown so that nobody expects them to add up.